# Listing skills and removing one in Python

To see which skills exist, a program written with the Anthropic Python SDK issues GET /v1/skills and receives a `SyncPageCursor[BetaSkill]`. To remove a skill, it issues DELETE /v1/skills/{skill_id} and receives a `BetaDeletedSkill` rather than a `BetaSkill`. The beta methods behind these requests are `client.beta.skills.list(**params)` and `client.beta.skills.delete(skill_id)`. Together with `create` and `retrieve`, they make up the set of four methods listed directly on `client.beta.skills`.

```python
# client is the SDK client
skills = client.beta.skills.list(**params)       # GET /v1/skills
result = client.beta.skills.delete(skill_id)     # DELETE /v1/skills/{skill_id}
```